**Q:** Key not in the picker. Paste the alias instead?

**A:** No, paste the key's own ARN. In the Claude Console on Claude Platform on AWS, the **KMS key ARN** field lets you select the AWS KMS key you're adding for customer-managed encryption keys (CMEK). If yours isn't listed, click **Enter ARN manually**, paste the ARN, and click **Add**. Picking from the list is optional and needs `kms:ListKeys` and `kms:DescribeKey`.

Giving the key an alias such as `anthropic-cmek` is fine, but Anthropic rejects alias ARNs in this field, and it rejects multi-Region keys too. To get the right value, open the key under **Customer managed keys** in the AWS KMS console and copy its ARN.